Which prospects deserve attention now, why does each one qualify, and what is the warm way in? A ranked prospecting list with reasons attached answers those three questions, and it can be built from a partner ecosystem by comparing a company's own prospects with the customers of its partners. In the Crossbeam Skills plugin for Claude, that work belongs to the skill named `crossbeam-ecosystem-prospecting`.